The owner of a wine-pairing assistant assumes that the address she used when subscribing through AWS Marketplace will be told about any spending stop. She has also looked, without luck, for a "notify all admins" option.

Her assumption holds only in part on Claude Platform on AWS. When requests stop because usage reached the tier cap, the monthly cap attached to the usage tier, the notice goes to the organization's **Email recipients** and to the AWS Marketplace sign-up address. When they stop because of an organization spend limit that an admin set, only the organization's **Email recipients** are notified. As for the missing option, role-based recipients aren't available on Claude Platform on AWS. She should add her own address, and each colleague's, to **Email recipients** under **Organization limit**.